Coefficient SuperAgent, a business data agent in the Claude marketplace, has three tools for Playbooks (which teams run for work they repeat) and three for tasks:

```
coeff_list_playbooks
coeff_get_playbook
coeff_run_playbook
coeff_list_tasks
coeff_get_task
coeff_run_task
```

Its listing also includes five other tools, shown here by name:

```
coeff_find_send_targets
coeff_send
coeff_list_conversations
coeff_poll
coeff_respond
```